**I run a proxy in front of an MCP server and see header values wrapped in `=?base64?...?=`. What is that, and can I accept uppercase `BASE64`?**

That wrapper comes from SEP-2243, the Model Context Protocol proposal for Streamable HTTP headers (created 2026-02-04, Final). When a tool parameter cannot safely travel as plain ASCII, the client MUST send Base64 of the value's UTF-8 representation in this form:

```text
Mcp-Param-{Name}: =?base64?{Base64EncodedValue}?=
```

The prefix `=?base64?` and the suffix `?=` flag the value as encoded. Both are case-sensitive and MUST appear exactly as shown, in lowercase, so an uppercase variant is not the marker. Servers and intermediaries that need to inspect such a value, your proxy included, MUST decode it. Verify details against the current MCP specification, since the SEP is a historical record.